A job that never reports back could leave an application waiting indefinitely after Claude ends its turn with an async tool call still running on the Claude Messages API. To prevent this, the application chooses a maximum wait that exceeds the duration of its slowest tool. With a test run that takes 4 minutes as the slowest tool, for example, the limit must be above 4 minutes. Calls that are still running when time is up get ended early with a `failed` result. This time limit belongs to the application and not to the API.